**Measuring what each level really costs**

Yusuf teaches a programming evening class and wants real numbers showing how token use in Claude Code changes as the model is told to work harder. He first planned to do all his runs and check the totals once at the end.

That plan fails because `/usage` reports only the session he is in. To compare effort levels, the setting for how many resources the model spends, he assembles the figures himself from separate fresh sessions, each in its own empty folder:

```
mkdir effort-low && cd effort-low && claude --effort low
```

He pastes the same prompt, runs `/usage` when the work comes back, writes down the session's token count, and types `/exit`. He then repeats this with plain `claude` followed by `/effort auto` for the default, and with `claude --effort max`. Apart from the token total, the `/usage` screen varies by plan.